After some tuning, Mei, a real estate agent, has an inbox cleanup prompt that flags the right Gmail messages in Claude in Chrome, the browser extension. She keeps it in a notes file and pastes it in each time, hunting for the latest version.

The notes file is unnecessary. Once a prompt works well, she can ask Claude to save it as a skill, which keeps it for reuse. The next time her inbox fills up, she types "/" and selects the skill instead of rewriting or pasting the whole prompt.

The route differs for anyone who still has the classic side panel. There, Mei would click the shortcut icon below the prompt, and it is saved as a shortcut.